**Our team uses Claude on Google Cloud, the Anthropic-managed setup. What URL and credentials do I need to remove an external key config?**

For Google Cloud (Anthropic managed), the Delete External Key request from the beta organization API goes to `claude.googleapis.com` under your project, and the bearer token is a gcloud application-default access token:

```bash
curl https://claude.googleapis.com/v1/projects/$ANTHROPIC_GOOGLE_CLOUD_PROJECT/locations/global/claudeOrganization/invoke/v1/organizations/external_keys/$EXTERNAL_KEY_ID \
    -X DELETE \
    -H 'anthropic-version: 2026-10-21' \
    -H "Authorization: Bearer $(gcloud auth application-default print-access-token)"
```

Fill in `ANTHROPIC_GOOGLE_CLOUD_PROJECT` with your project and `EXTERNAL_KEY_ID` with the ID of the External Key. The `gcloud` subcommand prints the token inline. Expect a rejection if any workspace still references that config.